# Troubleshooting: `bound to a different conversation` in Claude Code gateway traffic

**Symptom.** Your LLM gateway's log shows a `400` on a Claude Code request, and the message says a block is `bound to a different conversation`.

**Meaning.** The upstream rejected a thinking signature on a thinking block from an earlier turn. This message comes from the API's preserved thinking check, which fails when the `system`, `tools` or earlier `messages` content differs from the request that produced the thinking.

**Likely cause.** Check whether the gateway rewrites any of those three parts of the request. A gateway that does so can trigger the rejection itself.

**What Claude Code does.** Once it recognizes a rejected thinking signature, Claude Code removes the earlier thinking blocks, retries, and keeps them out of every later request. Thinking stays on, so new responses still include it.

**If the log shows two retries instead of one.** Claude Code may not have recognized the error body. For an unrecognized `400` or `422` on a request that carried `thinking` or `redacted_thinking` blocks from earlier turns, it can first resend the identical body in case the error was transient. Only when that draws another unrecognized `400` or `422` does it resend without the blocks, which tests whether the gateway rewrote the upstream's error for a rejected signature.

**Fix.**

1. Stop rewriting `system`, `tools` and earlier `messages` content.
2. If the gateway rewrites upstream error bodies, forward them unmodified.
3. If it must rewrite them, include this token in the message whenever the upstream rejects a thinking signature:

```text
capability_rejected: thinking_signature
```

With the original error body or the token, Claude Code recognizes the rejection and sends a single retry without the blocks.